A create request that opens a new message thread (beta) on the Claude Messages API can fail with a 400 when it resends a conversation under a different `system` prompt or different `tools`. The models affected are Claude Haiku 5.5, Claude Sonnet 5.5, Claude Sonnet 5.6, Claude Opus 5.5, Claude Opus 5.6, Claude Mythos 5.1, Claude Mythos 5.2, Claude Fable 5.1 and Claude Fable 5.2. The cause lies in the earlier reasoning carried in the messages: the change invalidates the existing `thinking` and `redacted_thinking` blocks.